Marta runs operations at a small translation agency and wants to package her team's workflow so that Claude can follow it, but she doesn't know where to begin. Such a package is a skill: a folder with a required SKILL.md file and optional scripts, references and assets.

The skill-creator guide gives her an order of work. It is kept as the reference file `skill-creator-original.md` in the skill-development skill of the plugin-dev plugin, in the repository anthropics/claude-plugins-official. Its Skill Creation Process starts with four steps:

1. Understanding the skill with concrete examples
2. Planning the reusable skill contents
3. Initializing the skill
4. Editing the skill

The guide says to follow the process in order and to skip a step only when there is a clear reason it doesn't apply. Marta therefore gathers examples of real requests before creating any files. Packaging and iteration follow as Steps 5 and 6.